The `role: "system"` exception in multi-model routing on the Claude API covers models, such as Claude Sonnet 5, that don't accept mid-conversation system messages. For such a model's requests only, the harness leaves the messages out and moves the instructions and tools still in force into the top-level `system` and `tools`. The stored history retains the messages, and a model that accepts them gets the full history again. A pair diff of consecutive requests can flag those switches; when the omitted messages are the only difference, the flag is not a finding.